**Q: FlitIQ in Claude is one carrier at a time, right? No way to dump the whole database?**

Correct. FlitIQ — FMCSA Carrier Intelligence, the FlitIQ plugin in the Claude marketplace, supports per-carrier lookups only. Two things are explicitly ruled out: it has no bulk export, and it has no list-all-carriers operation. For an individual carrier, the plugin gives Claude the same data that the FlitIQ web and iOS apps use, including identity, CSA BASIC scores, insurance detail, recent inspections, recent crashes, and per-docket operating authority. A request to export carriers in bulk or to list every carrier falls outside what the plugin offers.